**The `TranscriptsRole` resource in the EFS template has a trust policy but no permissions under it. Did something get cut off?**

Nothing is missing. In the CloudFormation template for an Enterprise Frontier Safeguards (EFS) customer-held S3 bucket, the transcripts and review roles get their S3 and KMS permissions from standalone `AWS::IAM::RolePolicy` resources instead of an inline `Policies` list. Look for `TranscriptsRolePolicy` and `ReviewRolePolicy`. Each one points at its role and puts the bucket name in its policy name:

```yaml
TranscriptsRolePolicy:
  Type: AWS::IAM::RolePolicy
  Properties:
    RoleName:
      Ref: TranscriptsRole
    PolicyName:
      Fn::Sub: "anthropic-efs-transcripts-${BucketName}"
```

`ReviewRolePolicy` has the same shape, with `Ref: ReviewRole` and the policy name `anthropic-efs-review-${BucketName}`. Read the published template for review only; the customer deploys the file from the **Connect storage** dialog box.